**Levels of support: how Messages API features combine with async tools**

Features of the Claude Messages API fall into several groups when a request uses async tools, meaning tools whose calls can still be running when Claude's turn ends. The wait tool, mentioned below, is the tool that Claude calls to wait on such work.

*Supported.* Token counting applies the same rules as a Messages request. Its total includes three items specific to async work: the wait tool, the text that the API adds to results, and any call that Claude still receives after a compaction summary. Mid-conversation tool changes, in which a tool is added or withdrawn, are supported as well.

*Supported on a condition.* Forcing tool use works only where both the model and the thinking setting permit forced tool use. A developer who forces a choice should be ready for Claude to pick the wait tool.

*Supported with limits.* Server tools, the MCP connector and programmatic tool calling can share a request with async tools, but none of their calls can be async. Message threads and server-side fallback belong to this group too, each with limits of its own.

*Restricted by organization.* Inference hooks are offered only to Claude Enterprise organizations.

*Not available.* Three features can't be combined with async tools: compaction on demand, batch processing and the SDK tool runner. The last of these shapes the code most visibly. With no runner to manage the exchange, the application sends its requests straight to the Messages API and implements the async tool loop itself.